**How much should a first Agent Skill draft contain?**

Just enough to close known gaps and pass the tests is the target for the first draft of an Agent Skill's instructions. Reaching that target takes preparation. The author gives Claude representative tasks with no Skill and records where it fails or lacks context. Three test scenarios are built around those gaps, and Claude's performance without the Skill is measured as a baseline. Only then are the minimal instructions written. Afterward the author runs the scenarios, compares the outcome with the baseline and refines. Anthropic calls this five-step process evaluation-driven development.